**New to M&A. What kinds of criteria usually show up in a "Material Contract" definition, according to Anthropic's corporate-legal plugin?**

The plugin's material-contract-schedule skill lists ten common categories of prong, a prong being one criterion in the definition:

- Dollar-value threshold (annual or aggregate)
- Term length
- Change-of-control or anti-assignment provision
- Exclusivity or non-compete
- Top N customer or supplier contracts
- Real property leases
- IP licenses (in-bound and out-bound)
- Related-party agreements
- Government contracts
- Contracts outside the ordinary course

These are things to look for in the purchase agreement's definition. The skill warns that they are not a substitute for reading the purchase agreement, and that the list the agreement itself uses controls.